Everything that a Claude scheduled task needs belongs in the user's instructions, according to Anthropic. The reason for this, along with an account of what happens on each run of a task, makes up one part of a live session on having Claude run recurring work on a schedule. That session is "Scheduled tasks: hand Claude the work you repeat every week", which Anthropic and its partner Andela set for Dec 22, 2026.